The layer underneath Anthropic's GitHub action that responds to `@claude` mentions is a base action, held in the repository `anthropics/claude-code-base-action`. The action built on that base can answer questions and implement code changes on GitHub PRs and issues. Its name is Claude Code Action, and its own repository is anthropics/claude-code-action.